**Q: Our Linux hosts already have an instance role with Bedrock access. That should cover Claude Desktop SSH sessions without any AWS config, right?**

An instance role isn't enough by itself. In a Claude Desktop SSH remote session on Amazon Bedrock, the Claude Code engine signs in only through the profile named in `inferenceBedrockProfile`, so that profile has to name its own source of credentials.

Create a profile with that name on the host, in a `config` file, a `credentials` file, or both. Put the files in `~/.aws`, or in the folder that `inferenceBedrockAwsDir` names if you set that key. Repeat this for each user who connects. Host-profile sign-in needs Claude Desktop 7.37095.0 or later and a Linux or macOS host.